A peak of 335,279 context tokens is comfortably under 1M but well over 200K, so a run of that size fits a 1M-token window and would have been stopped on a 200K one. Reaching it took only eight file reads, two notes and five turns. Those numbers describe the baseline, the research-agent run without any context management that the Claude Cookbook reported in its context engineering notebook on March 20, 2026.